Buyers, production planners and customer service reps who do their work in Infor M3 have a Claude plugin aimed at their roles. Using it requires the M3 connector (M3 BE MCP). The plugin is called Infor Industry AI for Claude, and its Claude marketplace listing is found at claude.com/marketplace/plugins/infor-industry-ai-for-claude.